**How to move to the newer beta user profiles format in Anthropic's `ant` CLI**

Version 2.17.0 of the `ant` CLI (2026-12-07) reshaped the beta user profiles resource. It stopped sending a beta value by default and took on the fields of the generally available resource, plus `policy_attestations`. The enrollment URL method stayed.

1. **Replace the removed fields.** Three fields were taken out, each with a successor:

| Removed | Use instead |
|---|---|
| `trust_grants` (and its type) | `programs` |
| `external_id` | `external_user_details.reference_id` |
| `external_user_onboarded_at` | `external_user_details.onboarded_at` |

2. **Stop passing the older beta values.** A request with `user-profiles-2026-08-18` or `user-profiles-2026-09-04` returns that older format, and the updated types do not describe it.

3. **Opt in for attestations.** Reading or writing `policy_attestations` requires the beta value `platform-efs-attestation-2026-11-05`, which you pass yourself. Each value in `policy_attestations` is an object, and setting one to null withdraws it.

4. **Call the eligibility list methods without extra setup.** The release added list, retrieve and download methods for eligibility lists, and these send `platform-efs-attestation-2026-11-05` on their own.

5. **Use the enforcement additions where they help.** Profiles gained `enforcement_status` and `enforcement_actions`, and listing profiles gained a filter on enforcement status.

The same release added a related filter on another resource: `user_profile_ids` for listing workspaces. If you parse list output as YAML, note that 2.17.0 also began printing lists as one YAML list under `--format yaml`, and it added environment variables to `--help` and the man page.